Blank status messages and a tighter output allowance can both follow a switch from thinking-off requests to adaptive thinking on Claude Sonnet 5.6, with no error from the Claude API. The blanks occur because this model's progress updates between tool calls are empty by default. The allowance is tighter because thinking is counted against the request's token limit. That limit is `max_tokens`, which appears as `MaxTokens` in C# and Go and as `maxTokens` in Java and PHP.